The investment-proposal skill in Anthropic's anthropics/financial-services repository specifies three deliverables in Step 4, Output, the last step of its workflow. The first is a PowerPoint presentation of 12-15 slides with firm branding. The second is a PDF leave-behind version of the proposal for the prospective client. The third is a one-page summary for the follow-up email.